Three jobs run in the background of a game developer's Claude Code setup, and he keeps glancing at the screen to see whether any of them is stuck on a question for him.

The `agent_needs_input` matcher on Claude Code's `Notification` hook, a shell command run when a notification fires, can do the watching. It fires when a background session starts waiting on his input while agent view is open. It also fires in a terminal session that shows an agent team teammate's terminal setup question, or auto mode's notice about classifier request charges, once he hasn't typed for about six seconds. The teammate setup case requires Claude Code v2.1.248 or later.

On Linux, with a desktop notification daemon running, he puts this in `~/.claude/settings.json`:

```json
{
  "hooks": {
    "Notification": [
      {
        "matcher": "agent_needs_input",
        "hooks": [{ "type": "command", "command": "notify-send 'Claude Code' 'A session needs input'" }]
      }
    ]
  }
}
```

For background sessions, he leaves agent view open so the alert can fire.